**Q: We run one project on Convex, one on Supabase and an older service on plain PostgreSQL. Which MCP servers would the Claude Code recommender point us to?**

The claude-automation-recommender skill in Anthropic's claude-code-setup plugin has a separate recommendation for each of those data backends. For a project that uses Convex, it recommends Convex MCP, which offers live deployment introspection, runs queries and mutations, and manages env vars and logs. For a project that uses Supabase, it recommends Supabase MCP for direct database operations. For a PostgreSQL or MySQL database, it recommends a Database MCP with query and schema tools. MCP servers are the skill's category for external tool integrations, and because the skill is read-only, setting each one up is a separate step.